**List Service Account Workspace Members and Create Service Account Workspace Member (Claude API, beta)**

List Service Account Workspace Members and Create Service Account Workspace Member are beta organization endpoints of the Claude API that share a path ending in `service_accounts`. The first lists a workspace's service account members with `GET`, and the second creates one with `POST`. Each requires an OAuth access token with the `org:admin` scope, and neither accepts Admin API keys.

```
GET  /v1/organizations/workspaces/{workspace_id}/service_accounts
POST /v1/organizations/workspaces/{workspace_id}/service_accounts
```